`IAnnotationController` and `ICustomImmersiveController` stand out among the Windows-only controllers under `IMeetingService` in the Zoom Windows Meeting SDK, because each has a Level 3 child. The Zoom plugin's singleton hierarchy guide, in Anthropic's knowledge-work-plugins repository, shows the first leading to `ICustomizedAnnotationController`, which is for Custom UI, and the second leading to `ICustomImmersivePreLayoutHelper`:

```
IMeetingService → IAnnotationController → ICustomizedAnnotationController
IMeetingService → ICustomImmersiveController → ICustomImmersivePreLayoutHelper
```